# Decision guide: does the plain prompt hold over a plugin's allow?

In Claude Code, any hook on `tool.check` may answer any verdict. The sec-default mod, where it is seated, lets a plugin a person installed tighten a verdict and never loosen it, on any surface, with one exception: the plain prompt, an ask that names nothing and that no host answers. These questions decide who settles it.

**1. Do managed settings set permission policy?** The prompt holds over the plugin's allow if they contain any key under `permissions`, or any of the following, whatever the value:

- `allowManagedPermissionRulesOnly`
- `autoMode`
- `disableAutoMode`
- `isolatePeerMachines`
- `sandbox`
- `hooks.PermissionRequest`
- the `allowModsToOverrideDenyRules` option

An administrator's `true` on that last option still lifts the hold.

**2. Does the session itself call for it?** The prompt also holds in a cloud session, in a session its starter holds to auto, where the host restricts personal config, where `--settings` set `permissions.disableBypassPermissionsMode`, and where a read fails.

**3. Is neither true?** Then the plugin's allow settles the prompt, and the person sees no notice.

**4. Was the policy actually visible?** Question 1 has limits. A managed source that was denied, that has not arrived yet, or that an administrator's higher source replaced reads as setting nothing, apart from what the engine takes from every source. The `--restricted` flag is not seen. Where nothing is set, a person's plugin can settle every ask that names nothing, and that includes the engine's safety prompts.